Live translation is a Claude feature that Anthropic announced in the Claude changelog on December 17, 2026, with a beta label. The entry files it under Voice and lists it for individual accounts. With live translation, a user and a person who speaks another language share one phone, and Claude translates out loud for both of them.